Knowing which customers qualify for zero data retention (ZDR) comes before any workspace is created, since a platform offering ZDR on Covered Models sorts its Claude traffic by that eligibility. The platform therefore confirms which of its customers are eligible as part of its preparation. It also needs the right level of access for the Legacy ZDR workspace setup, which means signing in to the Claude Console as an organization Admin or Owner.